`bash` is one of the built-in agent tools in Claude Managed Agents (beta), and with a self-hosted sandbox it acts on the worker host. That placement matters once the worker also wraps an MCP server, meaning the worker acts as the MCP client and serves the server's tools as custom tools. Each wrapped tool's name, description, and results enter the model's context as untrusted input, and they can influence how the agent uses `bash` and its other tools. Limit wrapping to MCP servers that you operate yourself or trust.